**`updates` thinking display mode in the Anthropic C# SDK**

`updates` is a thinking display mode that the Anthropic C# SDK added as a beta feature in version 12.43.0, released on 2026-08-26. It was not the only addition in that version, which also brought support for Organization API endpoints. The beta label in that release applied to the `updates` mode.